When a concert presale opens at noon, a ticketing company's fan-support assistant jumps from a trickle of conversations to thousands. It calls Claude Fable 5.2 with `speed: "fast"`, and some requests begin failing with `429` errors. The puzzling part is that the `anthropic-fast-output-tokens-remaining` header, which reports remaining fast mode output tokens, shows capacity to spare.

Fast mode is the premium-priced option for up to 2.5x higher output tokens per second, and it has its own ramp limits in addition to its dedicated rate limit. After a sharp increase in fast mode usage, requests can return a `429` error even while the organization is under its fast mode rate limit.

A `429` on a fast mode request therefore has more than one possible cause. When diagnosing it, the developer looks at whether tokens remain under the rate limit and also at how abruptly fast mode traffic rose. Here, the noon spike points to the ramp limits.